**Effort in two Claude APIs: where the value goes**

Effort, the Claude Platform control over how many tokens Claude spends on a response, is permanently active in the Messages API and in Managed Agents, so no activation step exists. Only the location of the value differs. Messages API requests carry it in `output_config.effort`, as this Python SDK call shows. Managed Agents reads `effort` from the agent's model object or from a session's model override.

```python
import anthropic

client = anthropic.Anthropic()

response = client.messages.create(
    model="claude-opus-5-6",
    max_tokens=4096,
    messages=[{"role": "user", "content": "Compare queues and streams"}],
    output_config={"effort": "medium"},
)
```